How can code find out, ahead of a request, whether a model can go on working while a slow tool call stays open? On the Claude API, the check can be made in code through the Models API. A program looks up the model there and decides from the result whether to declare the wait tool and send `status: "running"` tool results, the two parts of async tools on the Messages API. The field to read is `capabilities.async_tools.supported`.